**Crash-detection data in Claude for M365, December 3 to 7, 2026**

Crash-detection data was kept by the Claude for M365 versions of December 3 to 7, 2026. Those versions wrote one record in the `claude-office-inflight` store for each open pane and left one marker in local storage for each pane that closed. A marker held only a random ID. Neither records nor markers held document, conversation, or account details. Current versions keep neither kind, and they delete any they find each time a Claude for M365 add-in using the same store opens.